**Could someone map out the folders in an EFS S3 bucket? I'm trying to tell real data from test traffic.**

In an Enterprise Frontier Safeguards (EFS) bucket, transcripts sit under `transcripts/`. Review files use `review-cases/`, `review-responses/`, `review-summaries/` and `review-notices/`. Each grant and rule for retained data holds for the folders at the top of the bucket and again under `safeguards-data/`.

Test traffic comes from "Test setup" and later checks. They write, read and delete one small object under `verify/` or `safeguards-data/verify/`, and the transcripts check writes and deletes one under `transcripts/test-setup/`. These checks also read the bucket's configuration and try the roles. Some of those tries are meant to be refused.